A training coordinator at a contract research organization is preparing a one-slide overview so that colleagues know what to expect before they try an AI drafting tool for study plans. The Clinical Trial Protocol skill in anthropics/healthcare follows a workflow of six steps, numbered 0 to 5. Step 0 is Initialize, which collects information about the intervention. Step 1 is Research, which searches ClinicalTrials.gov and finds FDA guidance. Steps 2, 3 and 4 are Foundation, Intervention and Operations, which write the protocol's twelve sections in three parts. Step 5 is Concatenate, which combines them into the final protocol. The work is split this way to stay within output limits, and an interrupted run can continue from any step. His slide also notes that the finished protocol is preliminary.